The `zoom-meeting-sdk-windows` skill, part of the partner-built Zoom plugin in Anthropic's `knowledge-work-plugins` repository, is marked as not user-invocable. Its front matter, the metadata block at the top of `SKILL.md`, also lists five trigger phrases, all about the Zoom Meeting SDK on Windows:

```yaml
user-invocable: false
triggers:
  - "meeting sdk windows"
  - "windows meeting sdk"
  - "windows meeting bot"
  - "c++ meeting sdk windows"
  - "custom ui meeting windows"
```